**Can I trial PR Steward with three teammates first? Some of us use GitHub Enterprise Server, if that matters.**

Yes. On the Claude Ship page, the **Runs for** setting under the **Steward** switch decides whose pull requests PR Steward works on. **All eligible authors** is the broad option. For a pilot, choose **Listed users only** and type in your teammates' GitHub usernames.

Enterprise Server does matter. For repositories hosted on a GitHub Enterprise Server instance, use the username each person has on that instance. Someone who also opens pull requests in your github.com repositories needs both usernames entered.